A beekeeper named Ondine wants a script on her desktop that reads her hive inspection notes and asks Claude to flag colonies worth a second look. She assumed the first chore would be generating a secret and pasting it into a config file.

For code that runs on her own computer as she works, Claude Platform offers CLI sign-in. She installs `ant`, the command-line tool, and signs in through her browser. On macOS, Linux, or WSL:

```bash
curl -fsSL https://platform.claude.com/install/ant.sh | sh
ant auth login
```

The CLI stores a short-lived access token on her machine, so no key has to be created or copied. Her script then calls the Claude API as Ondine herself, scoped to the single workspace she picked during sign-in. If `ANTHROPIC_API_KEY` happens to be set in her shell, the SDK and CLI use that variable and skip the sign-in.